Moving a Slack bot's webhook server from a developer's machine into production means giving up the temporary public tunnel used for testing. For Anthropic's Slack bridge to Claude Managed Agents, that tunnel is ngrok, and the advice is to put a real deployment in its place, with nothing else changing for that step. The advice comes from the production notes of `skill.md` in the `managed-agents/slack` quickstart of the anthropics/claude-quickstarts repository on GitHub.